Before disabling brand templates for a hospital foundation's staff, the administrator, Kofi, plans a weekend of backups. He fears that the change will wipe everyone's saved styles and strip the branding from a donor presentation still in progress.

Claude Desktop on third-party (3P) calls these templates design systems, and Kofi turns them off by setting `artifactsDesignSystemsEnabled` to `false`, which requires Claude Desktop 19.9903.0 or later. Doing so deletes nothing. The conversation with the donor presentation keeps the design system that it already uses.

The change does restrict what staff can do while it is in effect. **Settings > Design systems** is hidden, users can't pick a design system for a conversation, and Claude stops applying the organization's default or a user's default. Design and Slides stay on, so staff can continue to request decks.